Some models on Claude Platform are open only to organizations that Anthropic has verified. The route to access is an application to whichever Anthropic verification program matches the intended use case, and the Cyber Verification Program is one example. The models under this limited availability are the Mythos versions, each with 1M tokens of context and up to 128K output tokens. For $10 input and $50 output per MTok (million tokens), a verified organization can run Claude Mythos 5 or Claude Mythos 5.1. The lower rate of $8 input and $40 output belongs to Claude Mythos 5.2.